**Q: When one of our developers opens an SSH session from Claude Desktop on 3P, which account does Claude actually run as on the Linux box?**

It runs as the SSH user. In an SSH remote session in Claude Desktop on third-party (3P), the interface stays on the user's device, while a remote server and the Claude Code engine run on the host. On a Linux or macOS host, both of those run under the account that was used to connect over SSH. Before you add a host to `sshHostAllowlist`, review what that account is allowed to do there, and include its `sudo` rules in the review. SSH remote sessions on 3P require Claude Desktop 1.40609.0 or later.